`exchange_client_credentials()`, from the `oauth2` crate, can supply the tokens for the `credentials()` function of the Anthropic Rust SDK (beta). It creates a client-credentials request, and `request_async(&http)` sends it. Build `http` with redirects disabled, so the client secret isn't sent on to another address. Below, `oauth` is a configured `BasicClient`:

```rust
let http = reqwest::Client::builder()
    .redirect(redirect::Policy::none())
    .build()?;

let client = ClientBuilder::from_env()
    .base_url("https://gateway.example.com")
    .credentials(async move || {
        let request = oauth.exchange_client_credentials();
        let token = request.request_async(&http).await?;
        anyhow::Ok(AccessToken::new(token.access_token().secret()))
    })
    .build()?;
```